**Following American pro and college sports with Claude**

College fans can ask Claude about NCAA football as well as both men's and women's NCAA basketball. Followers of US professional sports can ask about MLB, MLS, the NBA, the NFL, the NHL and the WNBA. For these competitions Claude can look up results, upcoming games, standings and detailed stats, and it currently answers in text on every platform. The lookups are part of the sports scores capability in the Claude apps.